A sales enablement specialist has two complaints about the competitor brief Claude drafted. It doesn't read like the battle cards her reps already trust, and she can't tell which claims to double-check, so she ends up verifying every line.

Two habits in Claude Cowork produce a better draft. For the format, she drops an example she likes into the working folder, the folder on her machine that Claude reads from and writes to, and Claude matches its structure and voice. A past battle card would serve. For the review, she adds one instruction to her prompt:

```
flag anything you're not confident about
```

Claude then marks the uncertain points, which tells her where to look first when she reviews the draft. The two practices can be used together on the same competitive teardown.